# Glossary: middleware vocabulary in the Anthropic PHP SDK

**Middleware.** Your own code, run around every HTTP request that the Anthropic PHP SDK client sends to the Claude API. You register it through the `middleware` request option.

**Callable form.** A plain PHP callable that takes the request and `$next` as arguments.

**Class form.** An instance of a class implementing `Anthropic\Middleware`. Its `handle()` method has the same signature as the callable form, and the `middleware` option accepts both forms.

**`$next`.** The function that runs the rest of the middleware chain and sends the request. The number of calls sets the behavior. A single call forwards the request. With no call, the middleware supplies a response of its own, a cached one for instance. Repeated calls send follow-up requests, which is how a custom retry works.

**Innermost `$next`.** The place where the SDK refreshes access tokens and signs or authorizes requests to cloud platforms. A request edited by middleware is signed after the edit, and every further call to `$next` is signed anew.

**Third argument.** An `Anthropic\RequestOptions` object in which the client's options and the options of the individual call are merged. A middleware that wants to read an option such as `fallbackState` declares the optional parameter `?RequestOptions $options = null`. The SDK fills this position on every call, so a callable whose third parameter already means something else has to be rewritten before it can serve as middleware.

**Read-only.** The way to treat that options object. All middleware in the chain and all retries of the request share the same object.